`roles` is a field on each group that List Compliance Groups (`GET /v1/compliance/groups` in the Claude API) returns. It lists the role IDs assigned to that group as an array of strings, and it can also be null. An example group with two assigned roles shows the field this way:

```json
"roles": [
  "rbac_role_01SGBg3kEnZrdsVR2QmyJbvD",
  "rbac_role_01HtCd4mFoAseWS3RnzKcwE7"
]
```